**Q: Half my strict tool's parameters are optional because they have obvious defaults, and now Claude Fable 5.2 requests are at the optional parameter limit. What would you change first?**

Start with those defaulted parameters. When a parameter always has a reasonable default, consider listing it in `required` and having Claude supply the default explicitly. More broadly, move parameters into `required` wherever you can.

The API compiles each schema into a grammar, and every optional parameter roughly doubles a portion of that grammar's state space, so each one you convert helps. On Claude Fable 5.2, other models numbered 5.5 or lower, and Claude Mythos Preview, structured outputs allow 24 optional parameters per request across strict tool schemas and JSON output schemas. The same fix applies if a request returns `Schema is too complex for compilation.`